**What evidence justifies nudging an Opus executor toward the advisor?**

*My gut says Opus could ask for help more. Is that reason enough to change the prompt?*

A hunch falls short. With the Claude API's advisor tool (beta), the executor model runs the task and consults a stronger advisor model. Anthropic publishes a short checkpoint block for Opus executors that under-call, and it is not a default. Add it to the system prompt only after you have observed Opus skipping the advisor on tasks where a consult would have helped:

```text
Call advisor for design, architecture, and risk questions where you won't touch a file. If your response would be analysis or a recommendation with no other tool calls, call advisor first. That judgment call is exactly where a second opinion is highest-value. (This does not apply to simple factual lookups or arithmetic; those you answer directly.)

Hard rule: your first write_file, edit_file, or state-changing bash call on a task must be preceded by an advisor call in the same or an earlier turn. Read-only orientation commands (ls, cat, grep, find) are not state-changing. This is a checkpoint, not a difficulty judgment. It applies to one-line edits too.
```

Opus typically calls at an appropriate rate unprompted, and a close variant of this text made it over-call on tasks whose first action needs no planning.